**Q: What goes in the header of the earnings update that the earnings-analysis skill (anthropics/financial-services) produces?**

The page 1 header in the skill's report template carries the company name and ticker, the quarter and year, and the current date. Below those come the rating action (maintain, raise or lower) together with the rating, the share price as of a stated date, and the price target. A changed target is written as old → new, and an unchanged one is written as maintained. The template shows it with placeholders:

```
[COMPANY NAME] ([TICKER])
[QUARTER] [YEAR] EARNINGS UPDATE

[Current Date]

Rating: [MAINTAIN/RAISE/LOWER] [RATING]
Price (as of [date]): $XX.XX
Price Target: [OLD → NEW if changed, or MAINTAIN $XXX]
```